**Q: I remember Ritholtz saying that Claude for Financial Advisors wasn't about cutting staff. Am I remembering correctly?**

You are. The Ritholtz quote in Anthropic's Claude for Financial Advisors announcement begins, "Nobody at Ritholtz is going to be replaced by a chatbot." It goes on to say that the math of the advice business is "hours, not headcount": an advisor has a finite number of hours, and most were going to prep and paperwork instead of paying clients. Ritholtz said the product can move that busy work forward across the systems the firm already uses, with the advisor staying in the loop on anything that reaches the client. The firm said this gives it meaningful time back, so clients get faster responses and more focused attention.